A kitesurfing school's booking bot checks conditions with a `get_weather` tool. Having recently used the Claude API's MCP connector, which needs a beta flag and `client.beta.messages.create(...)`, the developer assumes that attaching sample calls to a tool will need a flag too.

It will not. Sample calls go in `input_examples`, a plain field on a normal `tools` entry, so no beta header and no beta namespace are involved. The examples show Claude how to call the tool. Here one includes the optional `unit` and the other gives only the required `location`:

```json
{
  "name": "get_weather",
  "description": "Get the current weather for a location",
  "input_schema": {
    "type": "object",
    "properties": {"location": {"type": "string"}, "unit": {"type": "string", "enum": ["celsius", "fahrenheit"]}},
    "required": ["location"]
  },
  "input_examples": [{"location": "San Francisco, CA", "unit": "fahrenheit"}, {"location": "New York, NY"}]
}
```